**Ticket walkthrough: a new team asks for Claude in its Slack channel**

*Request:* "The design team would like Claude in #design. Nobody can switch it on by hand."

*Context:* This Claude Enterprise organization allows Claude Tag only in approved channels, keeps its settings in version control, and has Claude Tag read-only mode on. An organization owner turned that mode on to stop people from enabling Claude by hand and to prevent most manual changes between sync runs. The mode doesn't block API requests, so the beta Claude Tag API can handle the ticket.

*Resolution:*

1. Add #design to the configuration under Slack's own IDs, and declare `enabled` as `true`. A sync clears settings that the configuration doesn't declare, so an undeclared value would be cleared on the next run.
2. Look the channel up with the Python SDK:

```python
client = anthropic.Anthropic()

page = client.beta.organization.claude_tag.slack_channels.list(
    slack_workspace_id="T01ABCD2EFG",
    slack_channel_id="C05HJKL6MNP",
)

for channel in page.data:
    print(channel.id)
```

3. Set up the channel with `enabled` (`Enabled` for C# and Go) as `true`. Doing so on a channel that is already set up leaves its other settings in place.
4. Straight afterward, attach each Bundle, meaning a named set of access, that the team needs. The first session in #design then has its tools.

*Later runs:* Each sync finds channels by Slack ID, sets up missing ones, compares stored values with the configuration, sends the differences and clears what is undeclared. Reply mode (how Claude takes part in a channel) and an environment that is a restricted runner pool (usable by only some members) are exceptions to the last step. A sync can end running sessions or let Claude answer where it didn't before, so review the changes first.